**Forum thread: "Do I have to send a beta header to get thinking between tool calls?"**

**Question.** I maintain two services on the Claude Messages API. One calls Claude Opus 4.5 and the other calls Claude Sonnet 5.5. Which of them needs `interleaved-thinking-2025-05-14`? The Sonnet service also shows no thinking after some tool results. Is that a missing header?

**Accepted answer.** Interleaved thinking means that Claude can reason about a tool's result before its next call or its answer. Your two services get it in different ways.

Claude Sonnet 5.5 has it with available status. In the Messages API it belongs to adaptive thinking, where Claude determines when more thought is needed, and it is on by default. The header is required for only two models, Claude Opus 4.5 and Claude Haiku 4.5.

Your Opus 4.5 service does need it. Those two models interleave only when you combine extended thinking, which is deprecated, with the beta. A beta header opts a request in to a feature that isn't yet part of the standard API.

Check your platform as well. The beta includes both Opus 4.5 and Haiku 4.5 on the Claude API, Amazon Bedrock (bedrock-runtime), Claude Platform on AWS and Claude Models on Google Cloud (Anthropic managed). The separate Amazon Bedrock listing has Haiku 4.5 alone. Managed Agents lists neither model, so this route exists only in the Messages API.

The gaps on Sonnet 5.5 don't point to a missing header. It can think after each result, but it often goes straight on when the next call is obvious. To see the thinking that does occur, send `thinking={"type": "adaptive", "display": "summarized"}` (Python SDK) and read the thinking blocks in every response.